A developer at a news agency has a Go loop that asks every two seconds whether a research assistant's run has produced anything new. He tries to replace the polling with a live feed, writes `stream, err :=` out of habit, and gets an assignment mismatch from the compiler.

The method he wants is `client.Beta.Bedrock.Sessions.Events.StreamEvents`, a beta method in the Anthropic Go SDK (anthropic-sdk-go). It streams a session's events from GET /v1/sessions/{session_id}/events/stream. Unlike `Events.List` and `Events.Send`, it has one return value and no separate `error`.

```go
// params is an anthropic.BetaBedrockSessionEventStreamParams
stream := client.Beta.Bedrock.Sessions.Events.StreamEvents(ctx, sessionID, params)
```

Here `stream` is a `*ssestream.Stream[anthropic.BetaManagedAgentsStreamBedrockSessionEventsUnion]`. Assigning the call to a single variable clears the compile error. The arguments are a context, the session ID as a string, and the stream params.